**"Always start with the default model and effort level" and the Code tab**

**Always start with the default model and effort level** is a setting in **Organization settings > Models**, and custom roles with their own default have it too. When the organization default model overrides user selection, new local sessions in Claude Desktop's Code tab start on that default if the user can select it, even though the managed `model` key takes precedence in the terminal. To let users choose, removing the managed `model` key isn't enough. Also turn this setting off in **Organization settings > Models** and in each custom role with its own default.